**Why cloud-provider and telemetry-off sessions change on upgrade**

A developer who runs Claude Code on a cloud provider, or who has telemetry turned off, can notice different behavior immediately after installing a new version. Sessions like these don't retrieve feature flags from Anthropic, so the values come from the installed software instead. A release that ships a different value for one of those flags takes effect for such developers at the moment of upgrade, without producing an error. The values in question are Claude Code's built-in feature-flag defaults.